Before letting software shop for her pottery studio, Helen asks a simple thing: will the assistant be able to see the whole number on her card, or the number of her bank account?

For Claude Duet paying with Link, Stripe's digital wallet, the Claude changelog answers directly: "Claude Duet doesn't have access to your full card or bank account numbers." The same entry, dated October 21, 2026, explains how a payment goes through instead. Claude Duet finds the item Helen asks for and requests her approval. After she approves the amount in the Link mobile app or at app.link.com, Claude Duet pays with a one-time card limited to that amount.

The feature was announced as a beta, on Pro, Max, and Ultra plans in the US, with a US payment method.